**Where a connected MCP server's tools work in Claude Tag**

A connected MCP server makes its tools available to Claude in new threads, in every place where the connector applies. Depending on how the admin added it, that can be all workspaces and channels, one workspace or channel, or the places a bundle applies. The same holds for Claude Tag custom connectors generally: new threads pick up the connector on their own.